**Q:** My srt settings list barely any paths, yet on Linux the wrap fails on bubblewrap's argument limit when I run from my projects folder, which holds hundreds of git repos. What's eating the arguments?

**A:** Probably mandatory deny paths, the files Anthropic Sandbox Runtime (srt) always write-protects. They count toward bubblewrap's 9000-argument limit even though no configuration list holds them. A git repository directly inside a writable working directory takes four mounts: its hooks, its config, and the two directories above them. About 730 repositories reach the limit alone, and the error reports how many arguments are theirs. To cut the count, run from a directory with fewer repositories or have `allowWrite` name fewer of them. Lowering `mandatoryDenySearchDepth` leaves the deeper repositories unprotected.